**Architecture decision record: which authorization server will serve our Claude agents**

*Context.* Our self-hosted Claude Managed Agents deployment signs workload authorization grants, which are JWTs that an OAuth authorization server exchanges for MCP server access tokens. The deployment's users create agents and choose the MCP server, the scope, and the tenant (`aud_tenant`). The authorization server therefore has to run all of the grant checks on every request, including whether the agent can use the server in `resource` and hold the requested scope.

*Option A: the shared partner identity service.* Rejected. It serves several tenants, and grants must not be accepted when either the authorization server or the MCP server does. Pursuing it would begin with our operator asking the Anthropic account team.

*Option B: the legacy token service.* Rejected. It can't inspect the `typ` header, and a server that is unable to make a check must not accept grants. The operator would again have to ask the account team first.

*Option C: a Keycloak server for our single tenant.* Accepted. Keycloak, which is open source, lacks the `typ`, `agent_id`, and `resource` checks. It is the one exception to the rule about missing checks, since the guide "Set up Keycloak for workload authorization grants" makes up for them.

*Consequences.* The guide replaces steps 1 to 6 of the seven steps for trusting the deployment. Step 7 still falls to our administrator, who gives the operator the exact issuer URL, the token endpoint, the scope names, and any client ID. The administrator also reports whether a service on those ports or the MCP server's ports, such as an admin API, trusts the deployment's network.